**Q: Our architecture has quirks that a scanner wouldn't guess. Can I brief the Claude Security plugin in Claude Code before it scans?**

Yes. You can name up to 10 files in the folder that you scan, or type your own notes. Provide them in your request or when the scan asks. For example:

```text
/claude-security scan this repository, and read docs/arch.md first
```

Be selective about what you hand over. Give only notes and files that are up to date and that you trust, because a wrong statement can hide a vulnerability.

One Git detail matters if you plan to turn the findings into patches afterward: commit the files that you name instead of stashing them. In the example above, `docs/arch.md` should be committed before the scan.